# Checklist: keeping track of what Claude Code is doing

Use these steps when Claude Code runs work that you aren't watching line by line. The features in steps 2 to 4 were added in version 2.1.361, dated January 6, 2027.

1. **Confirm your version.** Run the command below and compare the result with the Claude Code changelog, where new features, improvements and bug fixes are listed by version.

   ```
   claude --version
   ```

2. **In VS Code, check the agent map.** The agent map opens with `/tasks`. Version 2.1.361 put waiting loops and scheduled prompts on it, each with its own button to stop it, so look there for anything you no longer want pending.

3. **In `claude remote-control` sessions, let background MCP tasks report.** MCP is the Model Context Protocol, and an MCP server's task can run in the background. The release added background MCP tasks to these sessions, so Claude is told when the server's task finishes.

4. **In VS Code's new look, choose how much you see.** The `claudeCode.expandByDefault` setting starts commands and thinking expanded, which helps when you want to read what Claude ran. If the Quote and Side question popup interferes when you select text, `claudeCode.showSelectionActions` turns it off. Both settings are for the new look.